# Design note: replacing an in-house Slack bot with Claude Tag

**Context.** A team runs a Slack bot it built on the Claude API. Like any such bot, it is software the team wrote and hosts: requests go out with the team's API key, the bot keeps its own Slack tokens, and it has no tool or memory beyond what someone coded. This note maps two of its homemade parts onto Claude Tag, the Slack app that Anthropic hosts, which covers hosting, credentials, customization, governance and billing.

**Stored preferences.** The bot has code that saves per-channel instructions and adds them to each request. Claude Tag ships with custom instructions, channel memory and routines, so the team doesn't write its own customization layer. Channel memory is the natural home for those saved preferences. Claude keeps these instructions for one channel and reads them in every session there, which suits anything meant to persist past a single thread. Because the memory belongs to one channel, the team should list which preferences apply to which channel before moving them.

**Access and spending.** The bot's code decides who may use it and tracks consumption. With Claude Tag, an admin sets access controls and spend limits in claude.ai admin settings. Usage is billed to the organization's usage balance, so the team should involve whoever manages that balance before switching.

**Outcome.** The work moves from maintaining a service to configuring one: an admin handles connections, access and limits, and channel members teach Claude their conventions in Slack.